# Design note: one Claude Code mod, several apps

A Claude Code mod's `ui.render` hook returns a tree of elements, and that tree can be drawn in the terminal, the Desktop app, or the VS Code extension. Three differences shape a design meant for all of them.

**Grids are terminal-only.** `Raster` draws a grid of colored cells and is the element to pick over a `Box` per cell for a sparkline, heat map, or game board. No app other than the terminal has it. Branch on `e.surface` in the hook and give the other apps text:

```javascript
const { Text } = $.ui.resolve(e)
if (e.surface !== 'terminal') {
  return Text({ children: ['The heat map needs the terminal.'] })
}
```

**Links are stricter outside the terminal.** In the Desktop app and VS Code, a `Link` falls back to plain text unless its `href` passes three tests. The URL uses `https:` or is an `http://localhost` address such as `http://localhost:3000`. It holds no `@`, so one in the path or query is written `%40`. Its spelling matches the result of `new URL(href).href`, apart from a missing `/` after the host, which rules out an uppercase host, a space, and `:443` on an `https:` URL. The terminal applies none of these tests, so a check there won't reveal the problem.

**Presses report their origin.** Claude Code calls a control's callback in the mod's module when the user acts on it. A `Button`'s `onPress(e)` can read `e.surface` to learn which app the press came from. An `Input`, available in the terminal, Desktop, and VS Code, takes `onSubmit(value)` and `onInput(value)`.